**I've only just started with Claude Code. In Anthropic's Level 1 workshop, do you just hand Claude the ticket and let it start writing code straight away?**

No, planning comes first. The relevant step of "Claude Code, Level 1: From Ticket to Pull Request" is called "Plan, then build". Attendees agree on the change in plan mode, and only then let Claude Code build it and run the tests. The sequence is plan, build, test, applied to a real ticket on a fintech merchant console. It puts into practice one of the habits Anthropic teaches in the workshop: "plan before you build".